**Need a list of specialists in a given city for referrals. Can Claude do that?**

Yes, with the NPI Registry connector, which searches the CMS registry of US healthcare providers identified by National Provider Identifier (NPI). Claude can find providers by specialty and geographic area to build networks, identify referral partners or analyze provider availability. Prompts can name a city, a ZIP code or a state:

- "Find all cardiologists practicing in Boston, Massachusetts"
- "Search for nurse practitioners in ZIP code 90210"
- "Find all general acute care hospitals in New York"

A provider's presence in the results is not proof of a license, so check with the state licensing board to confirm that one is active.